**Elapsed times: how fast work moved with Claude Tag**

Anthropic's Claude Tag guide for startups (November 13, 2026) reported several timings from the startups it interviewed. Claude Tag places Claude in a team's Slack channels, and a PR is a pull request.

**One bug at Campfire**, which builds an AI-native ERP for finance teams:

- Start: an engineer tagged Claude on a report that some finished answers from Campfire's AI agent weren't reaching users.
- 21 minutes later: Claude had a PR open.
- That afternoon: the PR merged.

**One alert at NavigateAI**, which builds AI copilots for construction field teams:

- Start: a Sentry alert fired.
- Eight minutes in: Claude had the root cause.
- 93 minutes after the alert: the fix was merged.

That incident illustrates the guide's report that NavigateAI's mean time to resolve issues had improved with Claude. Mike Chen, the company's head of engineering, said that fast-moving startups typically have to pick speed over structure and that "Claude Tag gives us both," because it connects the dots across all of the company's tools.

**June to the guide's publication at NavigateAI.** The company runs Claude Tag in about 90 channels, covering alert triage, bug bashes, quick feature building and support escalations. Over that period Claude opened about 223 PRs straight from Slack threads. Of those, 134 merged, and the median time from open to merge was two hours.

**The guide's headline list.** Alongside 21 minutes from Slack mention to open PR and 134 PRs merged from Slack threads, the guide highlighted a daily end-of-shift update that fell from 1 hour to 5 minutes, a no-code solution delivered less than 1 hour after a client ask, 2 days from Slack question to production, and recurring reporting prep shortened from days to hours.